After an eval run of a Claude app finishes, a developer usually asks where the scores are, where to read what happened, and where the crashes went. The `/claude-api build-eval` layout gives each question its own file. Crashes and other attempts with nothing scorable are logged to a sidecar called `errors.jsonl`. What happened, turn by turn, is saved once per case and repetition as `traces/<id>_rep<k>.json`. Scores sit in `results.jsonl`, where every case is a single JSON object.